**Blocked tool on my connector. Can Claude still call it from a Slack channel?**

No. When a tool in a personal connector (one added to your own claude.ai account) has the **Blocked** permission, Claude Tag doesn't use it in a Slack channel thread. Two parties can apply that permission: you, or an Owner acting for the whole organization. The outcome is identical in both cases. Choosing **Allow** or **Allow with review** for the task doesn't change this, since those choices approve the task while each tool's own permission governs whether Claude uses it.